Ngozi inherited a long list of MCP server URLs at an agricultural software company. After a colleague archives a tunnel, she has to work out which URLs on the list depended on it.

The `domain` field answers that. It appears in the `BetaOrganizationTunnel` object returned by the Claude Admin API's beta Archive Tunnel endpoint, and it holds the hostname that Anthropic assigned to the tunnel:

```json
{ "domain": "a1b2c3d4.tunnel.anthropic.com" }
```

An MCP server URL is routed through a tunnel when its host is a subdomain of that tunnel's `domain`. Ngozi can filter her list for hosts that sit under `a1b2c3d4.tunnel.anthropic.com`; those were the ones tied to the tunnel. Archiving retires the hostname permanently. The endpoint itself is deprecated, replaced by `/v1/tunnels` on the Claude API, and will be removed after a migration window.